**Detaching EFS storage from a workspace: is the beta header handled?**

*Quick one. Attach and detach calls via SDK or `ant`: automatic beta header or not?*

Not automatic. Attaching and detaching customer-owned storage for Enterprise Frontier Safeguards (EFS, in beta) are workspace requests that set `inference_data_privacy`, and neither the `ant` CLI nor the Anthropic SDKs add `efs-2026-10-01` to those. You supply it. In the CLI, include this flag on the command:

```
--beta efs-2026-10-01
```

In an SDK, pass `efs-2026-10-01` on the call yourself. The rule covers any workspace request in this setup that sets `inference_data_privacy`. External Storage requests, which work with Anthropic's record of your bucket, do get the beta header automatically.